Adding extra settings to a Claude Desktop device profile usually has no effect under Claude for Government. As soon as a user's configuration arrives from Claude for Government, the app disregards what the profile says for most keys beyond the required connection keys. A key does not escape this by lacking a counterpart on the Config page of the Claude for Government portal. Before adding one, an administrator should confirm that the Claude for Government documentation calls for it or that the Claude Desktop configuration reference labels it **MDM only**.